Order matters when a partly saved workspace request for Enterprise Frontier Safeguards (beta) comes back from the Admin API with an instruction about `none`. The instructed change happens first, and the resend of the same request follows it. This step applies only if the message asks for it. A Go or C# developer sets `SafeguardsStorage` to `none`, and a Java or PHP developer sets `safeguardsStorage`. Both are language spellings of the field `safeguards_storage`.